What should a script reply when a tool call pauses for approval and no person is following the run? In Claude Managed Agents (beta `managed-agents-2026-04-01`), it replies `deny`. A loop that sends `allow` to each paused call must never be the solution. Such pauses are possible under the permission policy `auto`, set as `"permission_policy": {"type": "auto"}`, so a client that uses this policy should not assume that all tool calls run uninterrupted.